**How a mid-conversation change affects the prompt cache on the Claude Messages API**

Prompt caching lets a request read an already processed prefix of its prompt instead of writing it again. What a change does to that cache depends on where the change lands. Anthropic measured this on October 20, 2026, on Claude Fable 5.1, Claude Opus 5.5, Claude Sonnet 5.5, and Claude Haiku 5.5. The requests used the Messages API with no tools, adaptive thinking, each model's default effort, the 5-minute cache, a cache breakpoint on the system prompt, and automatic caching. The cached conversation held about 101,000 tokens, of which 20,000 were the system prompt.

The changes fall into three groups.

1. **Everything is read.** A per-message effort change read all 101,000 tokens and wrote none, exactly like an unchanged request. A 25-token mid-conversation system message, or a 25-token status line at the end of the newest user turn, also read everything and wrote only the new text.
2. **Only the system prompt is read.** A top-level effort change read the 20,000-token system prompt and wrote the other 81,000 tokens. The change was to `low` on Claude Fable 5.1 and Claude Sonnet 5.5, and to `high` on Claude Opus 5.5 and Claude Haiku 5.5.
3. **Nothing is read.** Adding the same 25 tokens at the front or the end of the system prompt caused all 101,000 tokens to be written.

The next request shows whether the cost recurs. After a system message, a top-level effort change, or 25 tokens appended to the system prompt, the following request read the new prefix, so any rewrite was paid at most once. A new status line at the front of the system prompt wrote everything again.